**A `server_tool_use` block came back with no result. Is that a bug?**

*I'm new to the Claude Messages API and building a loop with async tools, where slow custom tools report results later. One response had a server tool call and nothing answering it. Did the call fail?*

It just hasn't run yet. A response can include a `server_tool_use` block, or an `mcp_tool_use` block from the MCP connector, without a result. To detect this, take the block's `id` and look for a later block in the same response that carries it as `tool_use_id`. If there's none, the call is unfinished.

The API executes that call once your next request arrives. Check `stop_reason` to decide what that request contains: `pause_turn`, `tool_use`, and other values such as `max_tokens` each need different handling.